`rbac_group_order` is the order of RBAC Groups with Claude Code managed settings in the beta Claude Code Managed Settings API for Claude Enterprise organizations. When the Set RBAC Group Claude Code Managed Settings endpoint creates settings for a group that had none, they are added at the end of this order. When it replaces settings that already exist, they stay where they were. A member of the newly added group who also belongs to an earlier group keeps the earlier group's settings until the new group is moved up.